An IT administrator at a logistics firm is building a panel that shows which Zoom account options are locked and lets her change those locks. She assumes the permissions for viewing and for changing come in matching pairs.

They do not match in the granular OAuth scopes reference (`granular-scopes.md`) of the partner-built Zoom plugin in Anthropic's knowledge-work-plugins repository, which gives the scope, or permission string, for each Zoom API endpoint. "Update locked settings" lists two scopes, `account:update:lock_settings:master` and `account:update:lock_settings:admin`. "Get locked settings" lists only `account:read:lock_settings:master`, with no `:admin` counterpart. The editing half of her panel has a listed scope under either suffix, while the viewing half has only the `:master` one. The scope names spell the resource as `lock_settings`, even though the endpoint names say "locked settings".